An interactive Claude Code slash command names the tools it uses in the frontmatter at the top of its Markdown file, and the question-asking tool AskUserQuestion goes on that list with the rest. In Anthropic's plugin-dev command-development skill, the multi-stage workflow example combines it with Read, Write and Bash, while the basic setup example has only `AskUserQuestion, Write`. The field that holds these names is `allowed-tools`:

```markdown
---
description: Multi-stage interactive workflow
allowed-tools: AskUserQuestion, Read, Write, Bash
---
```